**`getAccountChannels`, `searchChannels` and the retention operations in Zoom Team Chat**

`getAccountChannels` lists an account's public channels in the Zoom Team Chat API, and `searchChannels` searches a user's or account's channels. `getChannelRetention` reads a channel's retention policy, while `updateChannelRetention` changes it. All four are account-level endpoints in the Team Chat reference of the Zoom plugin in anthropics/knowledge-work-plugins, with these methods and paths:

```
GET   /chat/channels                         getAccountChannels
POST  /chat/channels/search                  searchChannels
GET   /chat/channels/{channelId}/retention   getChannelRetention
PATCH /chat/channels/{channelId}/retention   updateChannelRetention
```